The old agent's resource block stays in your Anthropic Terraform provider configuration for the first of the two applies that move deployments to a new agent. That first apply carries three changes:

- a resource block for the new agent
- each deployment's `agent` argument pointed at the new agent, with `version` changed too if the argument sets it
- deletion protection turned off on the old agent

Once it succeeds, remove the old block and apply again. Destroying an agent permanently archives its deployments, so wait for that success.